**Q: Surely PNG is the better choice for chart crops? Why does the Claude Cookbook zoom tool hand them back to Claude as JPEG?**

The reason is request size. Each crop is magnified to fill the model's whole image budget, and every tool result stays in the conversation, so the crops add up as Claude keeps zooming. A few full-budget PNG crops of detailed charts can exceed the Claude API's 32 MB request size limit, while JPEG keeps each zoom to a fraction of that. The Python recipe protects thin colored lines by saving with the Pillow options `quality=92` and `subsampling=0`. For conversations that accumulate many large images, the Files API keeps request payloads small regardless of history length.